**When does an environment key on self-hosted Claude Managed Agents have to be replaced because of a CLI mistake? I want the trigger spelled out for our incident checklist.**

Replace the key if a developer's worker sent it to `api.anthropic.com`. That can happen when someone runs `ant beta:worker` in a terminal where `ANTHROPIC_BASE_URL` isn't set. Passing `--profile cma-server` is no protection, because worker commands ignore `--profile`.

Creating environment keys belongs to the `admin` role and the server API key, so a caller with the `developer` or `user` role needs an administrator's help. To avoid a repeat, the developer sets the variable to the URL used at login before starting a worker, and does so again in each new terminal:

```bash
export ANTHROPIC_BASE_URL=https://cma.example.com
```